**`organization_role`**

`organization_role` appears on user records from the Claude Compliance API and gives the user's built-in membership level within the listed organization. Its value is one of `admin`, `billing`, `claude_code_user`, `developer`, `managed`, `membership_admin`, `owner`, `primary_owner`, or `user`. The field is independent of any custom role-based access control (RBAC) role assignments returned by the List roles endpoint.